**HTTPS for production Zoom Team Chat apps**

HTTPS is mandatory for a Zoom Team Chat app in production, according to the Team Chat troubleshooting guide in the partner-built Zoom plugin for Claude (repository anthropics/knowledge-work-plugins). The guide states that "Production MUST use HTTPS" and gives the reason: Zoom rejects HTTP endpoints. Serving HTTP instead of HTTPS appears among its common causes of an app that works locally but not in production.